**I'm new to this. If I add the Viberate music plugin to Claude, which tools does it have for looking into a particular musician or band?**

The Viberate music data plugin for Claude lists eight artist tools on its Claude marketplace page:

- `get_artist_audience`
- `get_artist_chart`
- `get_artist_details`
- `get_artist_events`
- `get_artist_metrics`
- `get_artist_spotify_playlists`
- `get_artist_top_tracks_by_channel`
- `get_artist_tracks`

All eight share the `get_artist_` prefix, and they make up the largest group of tools in the plugin. Their names cover audience, chart, details, events, metrics, Spotify playlists, top tracks by channel, and tracks. The plugin also has a search tool for artists, `search_artists`, which sits with its other search tools, `search_festivals` and `search_tracks`.